# Worked Example: Deciding the Next Step After Two Modules Are Built

Suppose a team uses the Code Modernization plugin for Claude Code on a system named `billing`, chose `transform`, and runs `modernize-status` to see where things stand.

The inventory finds two module folders under `modernized/billing/`, each with tests and a `TRANSFORMATION_NOTES.md`. For the transform stage that file is the completion marker, so both count as transformed. Had the team chosen reimagine, the output would sit in `modernized/billing-reimagined/` with per-service acceptance tests, and the marker would be the `CLAUDE.md` handoff, since reimagine does not write `TRANSFORMATION_NOTES.md`.

Next is `EQUIVALENCE.json`, which tallies cases executed, same and differing. A single differing or missing case is a failure, and so is a run that executed zero cases.

Then comes `VERIFICATION.md`, produced by `/code-modernization:modernize-verify`, with a verdict of PROVEN, PARTLY PROVEN or NOT PROVEN per built module and a record of whether a person signed it. Here the first module is PROVEN and signed. The second module's code was edited after its verification was written, which makes it not proven yet; having no `VERIFICATION.md` at all would have the same effect.

The report ends with its three-line verdict. "Where you are" states the furthest completed stage and its coverage, in the style of "mapped 100%, 2 of 14 modules transformed, 1 proven". "What is stale" names outdated artifacts or says "nothing". "Next command" gives one exact command line with a one-line reason, and here it is `verify`. The command instructs Claude never to call a built module done until `verify` says PROVEN and a person has signed it, and to place `verify` ahead of building the next module.